**No email or accounting connector set up. Is restock still usable?**

Yes. The `restock` skill in Anthropic's Small Business plugin has a fallback for each case. Without a mail connector (Gmail or Microsoft 365), the purchase order (PO) and the vendor email come out as files that the owner sends by hand, and the skill counts that as a complete outcome. Without a ledger connector, the coded memo that records the spend is produced as an import file and a summary alongside the PO. The three-way match of bill, PO, and receiving ticket still happens later, done by hand against a record that exists.